**Code review: ending an `ant` CLI admin session**

A teammate proposes this runbook for Admin API work with the Claude Platform `ant` CLI:

```bash
unset ANTHROPIC_API_KEY
ant auth login --profile admin --admin
export ANTHROPIC_AUTH_TOKEN=$(ant auth print-credentials \
  --profile admin --access-token)
ant organization:users list
exit
```

**Comment 1: record the active profile first.** A profile is a named sign-in, and commands that name none use the active one. A sign-in that names a profile through `--profile` or `ANTHROPIC_PROFILE` activates it. Add `ant profile list` at the top and note the entry with the asterisk.

**Comment 2: `exit` is not enough.** Closing the shell undoes `unset` and `export`, which affected only that shell. It leaves `admin` active, though, so `ant` and other clients in other shells that follow the active profile can keep running as an admin. With another profile available, switch back to the earlier one. If that was `default`:

```bash
ant profile activate default
# Optional, if the next admin session won't need this credential:
ant auth logout --profile admin
```

After switching, the `admin` credential stays on disk. The optional logout revokes its tokens on the server and deletes it.

**Comment 3: cover users with no other profile.** They should run `ant auth logout --all`, which revokes tokens on the server and wipes every profile and credential, so `admin` doesn't remain active. Plain `ant auth logout` does less: it drops the active profile's credentials and preserves its organization and workspace.

**Comment 4: allow for keeping the shell.** In that case unset `ANTHROPIC_AUTH_TOKEN`, and set `ANTHROPIC_API_KEY` again if it's used.